**Running Server Card hosting checks from the command line**

Without opening a browser, you can still test how a Server Card (the JSON document describing a remote MCP server) is hosted. The MCP Inspector CLI runs the web client's hosting checks, leaving out only the browser CORS group, which is a real `fetch` from the Inspector page. In the web client's version of the report, available from 2.21.0, totals appear in the header of the **Checks** section and each request made during the run is listed under **Requests**. The CLI counterpart is named `server-card/check`.